A developer named Amara is setting up a managed-agent session for her firm's onboarding team. The team wants a spreadsheet at the end, but no Excel window or other Office app will be open in that session. She needs a way to get a workbook anyway.

The KYC Screener plugin on the Claude marketplace, which handles KYC ("know your customer") screening, includes a skill for this case called `xlsx-author`. The plugin's listing says that it produces a .xlsx file on disk instead of driving a live Excel workbook. The listing calls this approach headless, meaning that the file is written without an application window being operated.

The skill is described as being "for managed-agent sessions with no open Office app", which matches Amara's setup. With `xlsx-author`, the result is a .xlsx file saved on disk, and no running copy of Excel is driven to make it.